**Decision guide: does Together AI Skills fit the job?**

Together AI Skills is a Claude marketplace plugin that supplies Agent Skills for the Together AI platform. The questions below check a piece of work against what its listing says it covers.

**Is the work on Together AI?** Every area and capability that the listing names is stated for the Together AI platform, so this question comes first.

**Does it involve getting output from a model?** Inference and function calling are both among the plugin's stated areas. More specifically, the plugin covers serverless chat completions and batch inference.

**Does it involve adapting or assessing a model?** Training is a stated area, and the listing names fine-tuning and evaluations among the things covered.

**Does it involve media or embeddings?** The plugin spans audio, video and images, with image and video generation named explicitly. Embeddings are also in scope.

**Does it concern where workloads run?** Infrastructure is one of the plugin's eight areas. Dedicated endpoints, GPU clusters and sandboxes are all on the list of what it covers.

As an example, consider a team on Together AI that plans to fine-tune a model, run evaluations and use a dedicated endpoint. All three items fall within the listed coverage of Together AI Skills. The same holds for a team that needs batch inference alongside image generation.

The plugin's entry is at claude.com/marketplace/plugins/togetherai-skills.